**Triggering tests for Claude skills**

Triggering tests, as defined in Anthropic's Complete Guide to Building Skills for Claude, aim to ensure that a skill loads at the right times. The skill should trigger on obvious tasks and on paraphrased requests, and it should not trigger on unrelated topics. The guide's sample suite, for a ProjectHub skill, has two lists:

```
Should trigger:
- "Help me set up a new ProjectHub workspace"
- "I need to create a project in ProjectHub"
- "Initialize a ProjectHub project for Q4 planning"

Should NOT trigger:
- "What's the weather in San Francisco?"
- "Help me write Python code"
- "Create a spreadsheet" (unless ProjectHub skill handles sheets)
```